Every Monday, a regional sales manager reviews the pipeline with his team using a fixed qualification framework, and he wants any answer he gets to follow that same layout. The Claap plugin in the Claude marketplace covers this in two ways. Claude can query deals, companies and contacts together with their CRM fields, the data stored about them in the customer relationship system. Claude can also pull a saved view from Claap, such as MEDDIC, SPICED or an objection tracker. A saved view returns the answer in the shape the team already works in, so a manager whose reviews run on MEDDIC can ask Claude for that view and read the deals in the familiar structure.